From his laptop, an engineer at a car-sharing company needs to reach a freshly restored server inside a Kubernetes cluster so that he can redo last week's changes to the fleet-report agents.

For self-hosted Claude Managed Agents, the route is a port forward. The variable `$server` holds the name of the server's Deployment:

```bash
server=$(kubectl -n cma-server get deployment -l anthropic.com/role=server -o jsonpath='{.items[*].metadata.name}')
```

He forwards port 8400 on the local address and leaves the command running:

```bash
kubectl -n cma-server port-forward --address 127.0.0.1 svc/$server 8400:8400
```

Next he opens a second terminal, points his client at the server there, and uses that terminal from then on. The record corrections happen in it: repeating changes made after the backup, and running `cma-server-admin` commands with `-base-url http://127.0.0.1:8400` to list, revoke and mint environment keys.